Two datasets sit on a drug discovery analyst's drive: an annotated atlas and a collaborator's fresh sequencing run. When he tries to line them up to carry cell labels across, their gene lists barely overlap.

This is the gene mismatch issue in the troubleshooting table of `label_transfer.md`, part of the scvi-tools skill in Anthropic's bio-research plugin. For scANVI label transfer, the table names different gene naming as the cause and converting gene IDs as the solution. It matters because the workflow marks it as critical that the query (the unannotated data) uses the same genes as the reference.

He can measure the overlap with the file's own check:

```python
common_genes = adata_ref.var_names.intersection(adata_query.var_names)
print(f"Common genes: {len(common_genes)}")
```

Once he converts the gene IDs so both datasets name genes the same way, he reruns the check and then subsets the query to the reference genes.